**Q: Did humans label all the text that Claude's underlying model first learned from? That sounds like an impossible amount of work.**

They didn't need to, since that first stage uses unlabeled text. The stage is called pretraining, the initial process of training a language model on a large unlabeled corpus. Claude's underlying model is an autoregressive language model, and such models are pretrained on one objective: given the previous text in a document, predict the next word. Human feedback belongs to a different technique, RLHF (reinforcement learning from human feedback), which together with fine-tuning is used to refine a model once it has been pretrained.